**The TomTom Maps plugin for Claude**

TomTom Maps is a plugin listed in the Claude marketplace at claude.com/marketplace/plugins/tomtom-maps. Its one-line description reads "TomTom maps, routing, geocoding & traffic data," and the page carries an "Add to Claude" link. Geocoding, one of those four subjects, means turning an address or place name into geographic coordinates.

The listing calls the software the TomTom Maps MCP Server, where MCP stands for Model Context Protocol. According to that listing, the server simplifies geospatial development by giving access to TomTom's location services. Four services are named as examples: search, routing, traffic and dynamic map rendering. The description adds that native modules come bundled.

Fifteen tools appear on the plugin's page, and every name starts with the prefix `tomtom-`. In the order listed, they are:

1. `tomtom-geocode`
2. `tomtom-reverse-geocode`
3. `tomtom-fuzzy-search`
4. `tomtom-poi-search`
5. `tomtom-nearby`
6. `tomtom-poi-categories`
7. `tomtom-area-search`
8. `tomtom-ev-search`
9. `tomtom-search-along-route`
10. `tomtom-routing`
11. `tomtom-reachable-range`
12. `tomtom-ev-routing`
13. `tomtom-traffic`
14. `tomtom-dynamic-map`
15. `tomtom-data-viz`

The services in the description have counterparts among these names. Routing matches `tomtom-routing`, traffic matches `tomtom-traffic`, and dynamic map rendering matches `tomtom-dynamic-map`, while five of the tools carry the word "search" in their names.